Every Monday, the IT administrator of a film post-production house works through a backlog of editors asking to spend more on Claude Enterprise. Most decisions are routine, yet people wait days for them.

The Spend Limits API lets a scheduled job handle this. It exposes members' spend limit increase requests, and the job runs in three steps. First, fetch pending requests from `GET /v1/organizations/spend_limit_increase_requests`. Second, apply the company's own approval policy; one example auto-approves when the member's current `amount` (their cap) is below a threshold and routes larger caps for manual review. Third, resolve each request by posting to its `/approve` endpoint with a new cap, or to its `/deny` endpoint.

The Enterprise Admin API key needs `read:spend_limits` to list and `write:spend_limits` to resolve. This works for Claude Enterprise organizations only, not Claude Platform (Claude Console) organizations.